A failed request to Update API Key, the beta Claude API endpoint at `POST /v1/organizations/api_keys/{api_key_id}`, can come back in two forms: one of the general HTTP errors that any Claude API method may return, or an error code particular to this endpoint. Code that handles the second form reads the response body, descends into `error`, then `details`, and finds the code at `error.details.error_code`.